**`BetaMessageAccumulator` (Anthropic Java SDK)**

`BetaMessageAccumulator` accumulates a `BetaMessage` object from a Claude API stream in the Anthropic Java SDK. It is the counterpart of `MessageAccumulator`, which records streaming events and produces a `Message`, and the two are used in the same manner. That pattern has three steps: create the accumulator, pass it each event while the stream is processed, and read the accumulated object once the stream has been consumed.